For developers interested in how to monitor and secure agents at scale when using Claude on Google Cloud, Anthropic and Google Cloud offer a webinar that can be watched on demand. It appears in their technical series "Build faster with Claude on Google Cloud" under the title "Claude on Google Cloud: Monitoring and Securing Agents at Scale".